After weeks of slide decks about redesigning how his department delivers software, a platform team lead at a manufacturer wants something practical. He would like his engineers to try the new way of working on something they actually have to ship, and he is unsure how to set that up.

Anthropic's on-demand webinar "From Claude Code to an AI-native SDLC" teaches how to run one real feature through the new process in a hands-on workshop. The scope is one feature, and the feature is real work. The new process is the AI-native software development lifecycle (SDLC) that the session describes, running in the organization's own environment and under its own controls. The featured speakers are Louis Claxton, Forward Deployed Engineer at Anthropic, and Reshmi Krishna, Applied AI Leader at Anthropic.